A developer-tools company runs a cleanup script that removes old Claude Managed Agents environments with twenty parallel workers. The same worker pool handles sessions without trouble, but here it runs into HTTP 429 responses.

Environments have tighter limits than the Agents, Sessions and Vaults endpoints of Managed Agents (beta). All operations on Environments endpoints are limited to 60 requests per minute per organization, with a maximum of 5 concurrent requests. By comparison, Agents, Sessions and Vaults allow 300 create operations and 600 other operations per minute.

The Environments limit covers all operations, so in the Python SDK a call to `client.beta.environments.list` counts just as `client.beta.environments.delete` or `client.beta.environments.create` does. The script is changed to keep at most 5 Environments requests in flight and to send no more than 60 in a minute, leaving room for other code in the same organization.